**Limiting how long a Claude Code Action v1.0 job runs**

A 30-minute timeout for a workflow running Claude Code Action v1.0 is set on the job, using GitHub Actions' own setting:

```yaml
jobs:
  claude-task:
    runs-on: ubuntu-latest
    timeout-minutes: 30 # Moved to job level
    steps:
      - uses: anthropics/claude-code-action@v1
        with:
          anthropic_api_key: ${{ secrets.ANTHROPIC_API_KEY }}
```

Nothing about the timeout appears under `with:` in this version. During migration from v0.x, the job-level `timeout-minutes` key takes over from the action's former input, `timeout_minutes`.